To cut spending, an admin for a pest control advice line set one model's limit to zero in the production workspace. That model happened to be first on the app's list of backups, and the developer assumed the next one would take over. Declined questions started reaching customers instead.

In Claude API server-side fallback (beta header `server-side-fallback-2026-07-01`), the `fallbacks` field lists models that can retry a refused request. A workspace rate limit of 0 on a fallback model ends the process at that entry. The response is the previous model's refusal, and no later entry runs. The symptom differs from ordinary rate limiting or overload, where `stop_details.recommended_model` names the fallback model: with a limit of 0, the field is `null`. The developer should compare each model in `fallbacks` with the workspace's limits, then remove the blocked model or have its limit raised.